A support engineer at a company that sells warehouse scanners has two recurring headaches. A customer reports that "something broke" and she cannot tell which call went wrong. And the scanners and their APIs sit inside the customer's own network, out of her normal reach.

The ngrok plugin in the Claude marketplace names both tasks in its list of things to ask Claude. According to the listing, a user can ask Claude to "see exactly which request failed and why," and can ask it to "connect to devices or apis in customer networks." For her, the first covers tracking down the failing call and its cause, and the second covers reaching the scanners on the customer's side. She adds the ngrok plugin to Claude and phrases each need as a request.